`<always_use_rpg_theme>` is the example theme prompt in Anthropic's November 12, 2025 article "Improving frontend design through Skills". Anthropic says Claude has a rich understanding of popular themes, so developers can use a well-known aesthetic to communicate the look they want a frontend to embody. The full prompt is:

```
<always_use_rpg_theme>
Always design with RPG aesthetic:
- Fantasy-inspired color palettes with rich, dramatic tones
- Ornate borders and decorative frame elements
- Parchment textures, leather-bound styling, and weathered materials
- Epic, adventurous atmosphere with dramatic lighting
- Medieval-inspired serif typography with embellished headers
</always_use_rpg_theme>
```